**Design note: when open scripts won't survive an error**

An application built on Claude Managed Agents with async tools (beta, header `managed-agents-2026-04-01`) may hold pending work, such as custom tool calls that a script made and that await the application's answer. The application needs to know when that work no longer matters. Most stops leave scripts open, so a `session.error` event alone doesn't settle it. Two patterns matter here. In both, "`exhausted`" refers to the type of the event's `retry_status`.

**Ended by the error itself.** Certain errors aren't stops, and the server responds to them by ending the thread's scripts and closing their calls. One example is a `session.error` that ends the turn because of an Anthropic safety check. Another is an `exhausted` error raised because the thread lacks permission to run or to use its model.

**Ended on the next run.** An `exhausted` error from outside a model request can come as a thread starts to run again. If the thread goes idle with `retries_exhausted` while scripts are open, those scripts last only until the thread next runs. At that point the server ends all of them, even ones waiting on the application.

**Consequence for the design.** Pending custom tool calls should be reconciled against result events. The server closes such a call by writing a `user.custom_tool_result` with `is_error` set to `true`, and a later answer has no effect on that call. In a self-hosted sandbox, a worker can still run a call that the server closed, so closure shouldn't be counted on to prevent an action there.